**Trying the connector with eight people first**

Jonas leads IT at a furniture manufacturer on Claude Enterprise. He wants eight volunteers to try Claude with Outlook and SharePoint before everyone does. His current plan is to ask the rest of the staff not to connect yet.

The recommended way to pilot the Microsoft 365 connector is app assignment, which restricts who can use it:

1. Enable the connector. Team and Enterprise Owners do this in organization settings, while individual plan users can connect directly.
2. Have a Microsoft Entra Admin complete the pre-consent setup.
3. Use Microsoft Entra Enterprise App assignment to restrict access to specific users or groups, for example by assigning only "IT Security Test Group" to the app.
4. Expand the groups progressively for a gradual deployment.

App assignment covers work or school accounts and doesn't apply to personal Microsoft accounts.